Ines, a computer science student, has inherited a thesis codebase from a former lab member. She wants help understanding it, but she wants to see every change before it lands and every command before it runs.

Claude Code's Manual mode is the permission mode for this. A session in Manual mode begins with read-only permissions. Whenever Claude Code needs to edit a file, run the tests or execute a command, it stops and asks her. At each prompt Ines picks between approving the action once and allowing it from then on, so she can loosen control gradually for actions she has come to trust.

Exploring the code stays quick, because a built-in set of read-only commands runs with no prompt. `ls`, `cat` and `git status` are examples. Seeing those run unasked is expected behavior in Manual mode.